Each dental lab that uses a certain order-management product types its own server address into a field in Claude before the product's connector connects. The vendor now wants new labs to create an account during that same step instead of emailing support.

The field stands in the way. Sign-up from a connector, offered through signing in with Claude (currently a Beta Service), requires that Claude display no form before the connector connects. A field for a server URL is one example of such a form, and a region picker is another. While the address field remains, the connector doesn't meet the prerequisites for the **Continue with Claude** option. The vendor would have to remove it, which goes together with another requirement: the connector's published Verified listing must have one server address.